A cooking instructor posts tutorials in English and has noticed comments from viewers who speak Spanish, Korean, and Portuguese. He wants on-screen text first and translated versions after that. The Descript plugin for Claude handles both steps under its caption and translate feature. It can add captions to any video, and it can translate subtitles into more than 60 languages. The instructor starts from a file, a link, or his Descript drive and tells Claude what he needs. For the Spanish version, the plugin's listing offers a ready example: "Add Spanish subtitles and export the SRT file." That request combines translation with the plugin's ability to export subtitles in SRT format.